**A "first-party" badge on the wrong server**

Owen's desktop tool, built on the TypeScript Agent SDK, lists its MCP servers and puts a "first-party" badge beside any server named `notes`. A tester added an unrelated server under that name, and it earned the badge as well.

The list is built from `McpServerStatus`, the type that reports a server's status, and the field for deciding how far to trust a server is `source`, not `name`. It says where the definition came from and uses the same values as `source` on `McpServerProvenance`: `sdk`, `plugin`, or a configuration scope such as `project`. Only the application's own in-process server reports `sdk`, whatever name another server is registered under.

```typescript
const firstParty = (s: McpServerStatus) => s.source === "sdk";
```

If Owen meets a `source` value he doesn't recognize, he treats that server like any server whose `source` isn't `sdk`. The field requires Agent SDK v0.3.274 or later.